Hoping to save time, a documentation agency tries to register one key for `*.github.io`, where its client sites live, with `/` as the path. The attempt is rejected and nothing is stored.

Both entries are invalid in the Claude Tag API (beta, Claude Enterprise organizations only). For a credential's `allowed_hosts`, the API refuses:

- IP addresses, names without a dot, hosts with a scheme or port, and a lone `*`
- `*.` entries spanning unrelated owners, like `*.github.io` or `*.com`
- hosts no credential can reach, for example Anthropic's own
- any host or wildcard overlapping a block entry for port 443 in any of your Bundles, even one limited to some methods or paths

For `path_prefixes`, it refuses `/` alone and anything not beginning with `/`. The agency should name the specific client hosts, and omit `path_prefixes` to cover every path.